Payroll previews from an HR assistant finish on the server, yet employees never hear the totals. The logs show a clean exit with no error. The Python loop, running against `claude-sonnet-5-5`, begins like this:

```python
while stop_reason == "tool_use":
```

The assistant uses async tools on the Messages API, answering the preview call with `status: "running"`. While that call is open, Claude can say something to the user and end its turn without calling a tool. That is normal and doesn't end the work, but the condition above turns false and the loop quits. A loop that exits on `end_turn` has the same flaw.

The API doesn't report which calls are running, so the application keeps its own record. If Claude ends its turn while a call is open, the loop waits for the preview and sends its `tool_result`, with the original `tool_use_id`, in a new `user` message.